Running `ant apply --dry-run -v` on Claude Managed Agents definition files prints the full plan, every field included, and changes nothing.

```sh
ant apply --dry-run -v agents/<name>.md environments/<name>.yaml
```

If that plan would create or change anything the author did not write, the user decides before work continues, and the same holds for adding `--force` or `--prune`. In a shell with no terminal, plain `ant apply` prints its plan and exits. It applies only with `--yes`, which represents the user's approval and is added once the user says to go ahead.